Nadia, a solo founder, has thirty test examples for her recipe app and wonders if that is too few to choose a model.

The "Dataset size vs. effect size" check in the eval-audit-and-sweep skill's audit checklist, from Anthropic's cwc-workshops repository, ties the answer to the product's stage. Twenty to fifty realistic, fast-to-run examples are usually enough to start, because early on the differences that matter are large relative to noise. As the product matures, more and more tasks should be added. For stable comparisons between closely matched systems, a reasonable target is ~50+ cases per slice of interest, with confidence intervals reported alongside the point estimate. When the set is smaller than that, the checklist says to run multiple trials per example and report the spread. Nadia's thirty examples fall within the starting range.